**Hardware and connectivity events in the Zoom Video SDK for Windows: what's available for mics, speakers, cameras, proxies and certificates?**

The callback interface `IZoomVideoSDKDelegate` has five device callbacks and four network callbacks, as listed in the Windows API reference of the partner-built Zoom plugin in Anthropic's knowledge-work-plugins repository. The device group is `onMicSpeakerVolumeChanged`, which passes both volumes as `unsigned int`, along with `onAudioDeviceStatusChanged`, `onTestMicStatusChanged`, `onSelectedAudioDeviceChanged()` and `onCameraListChanged()`. The last two take no arguments. The network group is `onUserVideoNetworkStatusChanged`, `onProxyDetectComplete()`, `onProxySettingNotification` and `onSSLCertVerifiedFailNotification`.

```cpp
virtual void onMicSpeakerVolumeChanged(unsigned int micVolume,
                                      unsigned int speakerVolume) = 0;
virtual void onCameraListChanged() = 0;
virtual void onProxySettingNotification(IZoomVideoSDKProxySettingHandler* handler) = 0;
virtual void onSSLCertVerifiedFailNotification(IZoomVideoSDKSSLCertificateInfo* info) = 0;
```